Priya leads a backend team that uses Claude Code on a payments service. When Claude breaks work into tasks, the list fills with titles like "fix stuff" and entries that have no description, so she rewrites them by hand each afternoon.

A `TaskCreated` hook in Claude Code addresses this at the point where it starts. Hooks are user-defined handlers, such as shell commands or HTTP endpoints, that Claude Code runs automatically at specific points in its lifecycle. The `TaskCreated` event runs when a task is being created via the `TaskCreate` tool. It is meant for enforcing naming conventions, requiring task descriptions, and preventing certain tasks from being created at all.

Priya's handler can inspect `task_subject` and `task_description` in the event's JSON input, allowing for the description to be absent. To reject a task, it exits with code 2 or returns `{"decision": "block", "reason": "..."}`.